# Tutorial: a grouped model report in Python from the Claude Models API

Token limits and features don't need to be hard-coded. The Models API's List Models endpoint (`models/list`) reports, for each available Claude model, `max_input_tokens`, `max_tokens`, a `capabilities` object and a `line`. The function below takes those entries as dictionaries and builds a report.

```python
from collections import defaultdict

def build_report(models: list[dict]) -> dict:
    report = defaultdict(list)
    for m in models:
        caps = m["capabilities"]
        report[m["line"] or "ungrouped"].append({
            "id": m["id"],
            "input_limit": m["max_input_tokens"],
            "output_limit": m["max_tokens"],
            "runs_code": caps["server_tools"]["code_execution"]["supported"],
            "code_calls_tools": caps["code_execution"]["supported"],
        })
    return report
```

**Grouping.** `line` names the model line, and it exists for jobs like this one or a model picker. Claude Opus 4.5 and Claude Opus 4.6 land together because each reports `opus`. The value is `null` for a model that belongs to no line, which Python reads as `None`, hence the fallback group. The code never parses `id` to guess a line. It also creates groups as values appear, because Anthropic might add lines and a fixed list would miss them.

**Two code columns.** `runs_code` shows whether the model accepts the code execution tool in at least one version. `code_calls_tools` comes from the top-level `code_execution` capability and shows whether code running in that tool can call the request's other tools, as in programmatic tool calling. The row for Claude Haiku 4.5 would read `True` in the first column and `False` in the second, so an agent that depends on programmatic tool calling must filter on the second.